A developer has received a replacement weather API key. She reruns the setup script of the road trip planner quickstart (anthropics/claude-quickstarts), and the old key is still in use.

That is by design. `./agents/setup.sh` runs `ant apply` for four Claude Managed Agents resources (the planner, the reviewer, the environment and the vault) and creates the two credentials once. Re-running it applies file edits to those four resources but leaves live credentials alone, so a flip of `injection_location`, the field that says where a secret may be substituted, survives.

There are two ways to rotate a vendor key. One is to update the credential's `secret_value` with `ant beta:vaults:credentials update`. The other is to run `./agents/teardown.sh`, which archives sessions and everything in `claude-lock.json` and then removes that file, and set up again.